Claude Cowork is built on the same agentic engine as Claude Code. That engine is the loop that lets Claude plan, work across tools and check its own output. The two products point the loop at different material: Claude Code applies it to a codebase, while Cowork applies it to the user's files and apps. A Cowork task therefore includes planning and self-checking as well as work with tools.